Default fast mode rate limits exist on Claude Platform for Claude Opus 5.5, Claude Fable 5.2 and Claude Mythos 5.2 in three usage tiers: Start, Build and Scale. Organizations in those tiers can use fast mode, the premium higher output rate, with these models without requesting access. The Evaluation tier is not among them, and an organization there gains the ability after it moves to Start, Build or Scale.